**Team memo: what changes when we adopt MongoDB Atlas keys for Voyage AI**

To the owners of our Python indexer and our TypeScript web backend:

Both services embed text with Voyage AI models using an API key that the Voyage AI platform issued. A model API key created in MongoDB Atlas is a different credential. MongoDB publishes a guide for applications that hold a platform key, titled "Migrate your applications to use the Atlas Embedding and Reranking API". Please read it before changing code. Three preparations apply to us.

*Creating the Atlas key.* Someone with an Atlas account, new or existing, opens our Atlas project and chooses **AI Model APIs** from the navigation bar. From there the sequence is **Create model API key**, a name for the key, and **Create**.

*Python indexer.* Check which release of the official `voyageai` package is installed. A model API key from Atlas requires version 0.3.7 or later, so anything older has to be upgraded first:

```bash
pip install -U voyageai
```

*TypeScript backend.* Voyage AI's official TypeScript client accepts an Atlas model API key once its `environment` option is set to this value:

```text
https://ai.mongodb.com/v1
```

The "TypeScript client" entry in MongoDB's documentation describes that option.

Reply with your installed `voyageai` version and the file where the TypeScript client is constructed, and we will schedule the two changes.